**The `∙` icon in agent view**

`∙` at the start of a row in Claude Code's agent view (research preview, opened with `claude agents`) means the background session's process has exited. The session is still usable. You can peek at the row by selecting it and pressing `Space`, which shows its recent output. Sending a reply, or pressing `Enter` on the row, makes Claude restart the session from its saved conversation.